Comparing timestamps as text is the wrong approach for Security posture results from the Compliance API on Claude Platform. One value may have no fractional seconds while another carries six digits, such as `2026-10-20T15:04:00.220114Z`. Converting each string to a time value before comparing handles both forms. The rule covers the times in the response, including the top-level `evaluated_at` and an attestation's `attested_at`.